Sharing the `api.anthropic.com` host does not make every Claude Platform endpoint equal when it comes to audit records of staff access. A human view of content in the Files API or Message Batches API falls outside coverage, the same boundary that zero data retention (ZDR) draws. A view of a prompt, a completion, or data placed directly in a Claude API input falls inside it, including when Claude Code sent the request with an API key. The feature applying these limits is Access Transparency.